TTFT, time to first output, treats a tool call differently depending on the application. In Claude latency work under `/claude-api latency-optimize`, the general rule ends the measurement at the first text or the first tool call, after any thinking. Voice applications are the exception. Because a tool call isn't speech, it doesn't end the measurement there, and only the first text does.